After a cleanup run, the developer of a laundromat machine-finder app audits access and spots two survivors: a service account still listed in the default workspace, and a federation rule still enabled in the "pilot" workspace. Both Terraform resources were destroyed without errors.

Each is a known exception in the Anthropic Terraform provider. Destroying `anthropic_workspace_service_account` normally removes the service account from the workspace. In the default workspace it only sets the account's role back to `workspace_user`.

Destroying `anthropic_federation_rule_workspace` normally disables the rule in that workspace. A rule with `applies_to_all_workspaces` set to `true` stays enabled there, which is the setting to check for "pilot".

If the identities are finished entirely, destroying `anthropic_service_account` archives the account and its service account keys, and destroying `anthropic_federation_rule` archives the rule. Both are permanent.